A data analyst named Sofia has inherited a colleague's Python MCP server. She has it connected in the browser-based tester and simply wants to see what functions it offers and try one, but she isn't sure which part of the page to open.

She is using the MCP Inspector, which the Python MCP SDK includes. As described for version 1, once the server is connected the inspector shows a navigation bar with sections such as Resources, Prompts and Tools. The Tools section is where the server's available tools are viewed and tested, so that is the one Sofia opens.

What happens next depends on the version. Version 1 had her click "List Tools" to see them all. Version 2, which `mcp dev mcp_server.py` now starts, lists them on the Tools tab without that button. Selecting a tool brings up a form for testing it.